**Thought experiment: changing one part of a prefilled request at a time**

A prefill is text in an `assistant` message placed last in `messages`. It sets how Claude's response begins, for example in a fixed format or without a preamble. This Python SDK request to the Messages API is the baseline. It uses Claude Opus 4.5, which is deprecated on Anthropic-operated platforms.

```python
import anthropic

message = anthropic.Anthropic().messages.create(
    model="claude-opus-4-5-20251101",
    max_tokens=1,
    messages=[
        {
            "role": "user",
            "content": "What is Latin for ant? (A) Apoidea, (B) Rhopalocera, (C) Formicidae",
        },
        {"role": "assistant", "content": "The answer is ("},
    ],
)
```

The baseline returns the `text` value `C`, because the prefill stops just before the letter. The `stop_reason` is `max_tokens`, since the limit of `1` ended the response, and `usage` shows 42 `input_tokens` and 1 for `output_tokens`.

**What if the code prints only `text`?** The reader sees `C`. The response holds just the continuation, so `The answer is (C` exists only after the code joins the two pieces.

**What if the answer needs a sentence?** One token is too few, and `max_tokens` must be higher.

**What if a `user` message follows the `assistant` message?** The `assistant` text is no longer last, so it stops being a prefill.

**What if the prefill ends with a space?** The API returns a 400 error for trailing whitespace.

**What if the model becomes Claude Opus 5.6?** The API returns a 400 error ("Prefill not supported"). Prefills work only on Claude 4.5 and earlier models that aren't retired on the platform in use.